**How a required eval caught invented risks**

Two project reports contained no risk section, yet Claude Haiku 4.5 named a top risk for each instead of returning null. An engineer had cut two instructions from the prompt: one about answering null when no top risk is given, and one about quoting the supporting line before answering. The ten-case pull request eval dropped to 80%, short of the 88% needed, and as a required check it held back the merge until a fix was pushed. Customers never met the faulty prompt. The story comes from Meridian, the fictional firm in Claude Academy's August 2026 smoke eval demo.